**Editing prompts in AI Fluency for Scientists (beta)**

AI Fluency for Scientists (beta), a Claude Academy course, has learners practice balancing their own thinking with AI help by writing paragraphs themselves and asking Claude to improve them. For the first paragraph, the suggested prompt is:

```
Edit this for clarity.
```

For the next paragraph, it is:

```
I want this paragraph to be the best that it can possibly be. What are three things I may not be considering that would help me get there?
```